The copy pattern for tool schema caching is the Python approach that the Claude Academy course "Claude with Google Cloud's Vertex AI" recommends for prompt caching. It copies both the tools list and the last tool schema before adding `cache_control`:

```python
if tools:
    tools_clone = tools.copy()
    last_tool = tools_clone[-1].copy()
    last_tool["cache_control"] = {"type": "ephemeral"}
    tools_clone[-1] = last_tool
    params["tools"] = tools_clone
```

Here `tools` holds the original schemas and `params` holds the request parameters. The two copies prevent accidental changes to the original tool definitions, which could cause issues if the tools are reordered later.